Taking a project from prototype to production in a single place, under an organization's oversight, is the purpose that the Claude Marketplace listing sets out for Netlify Enterprise. The intended users are teams whose work with Claude spans both internal tools and apps for customers. Once Claude has been used to build such an app, the team deploys it to Netlify, which the listing calls flexible and says an organization can oversee.